Months ago, the solo developer of a knitting pattern marketplace set up a few assistants and jotted their IDs on a sticky note that has since disappeared. She needs one of those IDs to start a new run.

In Claude Managed Agents, an agent is the definition that holds the model, system prompt and tools, and a session needs an agent that already exists. A bodiless `GET` to `https://api.anthropic.com/v1/agents` lists the existing agents:

```bash
HEADERS=(
  -H "Content-Type: application/json"
  -H "x-api-key: $ANTHROPIC_API_KEY"
  -H "anthropic-version: 2026-10-21"
  -H "anthropic-beta: managed-agents-2026-04-01"
)

curl https://api.anthropic.com/v1/agents "${HEADERS[@]}"
```

The beta header `anthropic-beta: managed-agents-2026-04-01` travels with the other common headers. The method decides what this URL does: with `-X POST` and a JSON body, the same address creates an agent, and the plain cURL command above only lists them.